# Scenario: one team lead wants tokens for one cost code

A team lead at a Claude Enterprise organization asks for November's token usage under `CC-4410` and nothing else. The value belongs to `cost_code`, a project tag, which is a label the organization puts on its claude.ai projects. The organization has access to project tags, so it can use the beta grouping by project and by project tag in the Usage and Cost Analytics API.

The analyst already has a cost request for November that groups by `claude_project_id` and `tags.claude_project[cost_code]`. Two changes adapt it.

First, the request moves to the API's usage endpoint. The parameters stay as they are, and the rows come back with `usage` in the place where cost rows have `cost`, so the parsing code reads a different field.

Second, the analyst adds a project tag filter, which limits the response to the rows for that one code. A project filter would do the same for a single project. A filtered request and a usage request can each cover up to 31 days, and November fits within that.

The lead then notices that one project shows fewer tokens under `CC-4410` than expected. That project received its tag on November 12, after work had begun. Reports count usage toward the value a project had when the usage occurred, so the earlier days have no `cost_code` value and fall outside the filter. Changing the tag now would not move them. For the next project, the lead sets the tag before anyone starts working in it.